The tunnel detail page shows the domain assigned to an MCP tunnel on Claude Platform (research preview), and the proxy's `tunnel_domain` setting has to repeat it exactly. Any difference leads the proxy to log `no route for host`. That message also turns up when `config.yaml` was changed while the proxy kept running, so finish the correction with a restart:

```bash
docker compose restart mcp-proxy
```